Requests to `/v1/messages` that include the `computer` toolset or tool are the ones covered when data handling status is stated for Claude's desktop control. Those requests use the computer use tool, through which Claude takes screenshots and operates a mouse and keyboard in an environment the developer controls. On that endpoint, the tool's HIPAA status is eligible. No other endpoint is named as applicable for it.